Coach message threads can be read in Claude but not changed, because the connector that surfaces them treats them as read only. The same connector displays a user's lab results and biological age, health document summaries, program and habits, and app insights. It is the Levels connector in the Claude marketplace, which brings data from the Levels metabolic health service into a chat.